For a quick pilot, a data team's administrator was handed a fixed AWS token string and asked to get five colleagues running Claude on Amazon Bedrock from their desktops.

In Claude Desktop on 3P, such a token goes in `inferenceBedrockBearerToken`, a string key labeled **AWS bearer token** and available since version 1.2581.0. It holds a static bearer token for inference. The key is not available in the Admin Console, so the administrator sets it in an MDM profile or the local configuration file, or returns it from a bootstrap server.

The static token is not the first choice. For providers that support profile or helper-script credentials, prefer those. The related keys are `inferenceBedrockProfile`, which names the AWS profile to use for inference credentials, and `inferenceCredentialHelper`, the **Helper script** setting.